# Worked example: an outreach email through enforce-voice

Suppose a sales rep uses Brand Voice, the Tribe AI plugin for Claude Cowork, and already has brand guidelines available. The rep wants an outreach email that follows them, which is the job of `/brand-voice:enforce-voice`: the command takes a content request as its argument and applies the brand guidelines to it.

```
/brand-voice:enforce-voice Write an outreach email to a new prospect
```

The words after the command name fill the slot that the argument hint shows as `<content request>`, and the command's instructions refer to them as `$ARGUMENTS`. After the guidelines are loaded and the request is analyzed, the instructions direct Claude through the remaining work.

**Setting voice and tone.** Claude applies the brand's voice constants, which take the form of "We Are / We Are Not" statements. Tone is flexed to suit the context, so Claude sets the formality, energy and technical depth for an email to a new prospect.

**Drafting.** The email is written under the voice, tone, messaging and terminology guidelines.

**Checking.** Before the rep sees it, Claude validates the draft against the do's and don'ts of the brand.

**Handing it over.** The rep receives the email along with a short account of the brand choices behind it. If the guidelines contain open questions that bear on this email, Claude notes them. The last instruction is to offer refinement, so the rep can give feedback and have the email revised.